Every interactive HTML artifact that Claude makes under Anthropic's algorithmic-art skill has to begin from the same foundation, one that already holds the exact page structure and the Anthropic branding. Claude can tell what to keep and what to swap out because extensive comments in that foundation mark the difference. The required file is `templates/viewer.html`, included with the skill in the anthropics/skills repository on GitHub.